**Q: I'd love to control plugin marketplaces, auto memory, and announcements for Claude Code centrally. Does the JSON in the Enterprise Admin Console cover any of that?**

It does, with some version limits. From the JSON on the console's **Claude Code** page, Claude Code applies `blockedMarketplaces` as a list of marketplace sources and `companyAnnouncements` as a list of text. A `blockedMarketplaces` entry that gives only a name blocks nothing, so specify the source.

Three more settings require Claude Code 2.1.359 or later: `strictKnownMarketplaces` takes a list of marketplace sources, `autoMemoryEnabled` applies when it's `false`, and `claudeMd` takes text. Check which version your developers run before depending on those three.